The prefix check behaves differently across Claude models. It tests that the `system` prompt, `tools`, and messages before a returned thinking block are unchanged, and on Claude Opus 5.6 a failure is a 400 error by default. Claude Opus 5.5 and Claude Sonnet 5.5 might accept the identical request with no error. Claude Opus 5, 4.8, 4.7, 4.6, 4.5, 4.1, and Claude Sonnet 5 don't run the check at all. Success on any of these models doesn't show that a history edit will pass on Claude Opus 5.6.